**Is there a way to use Make from inside Claude, and where do I get it?**

Yes. Make has a plugin in the Claude marketplace on claude.com, listed under the name "Make" with the tagline "Build Make automations and AI Agents from Claude". To install it, open that listing and use its "Add to Claude" button, which opens in a new tab. The tagline sums up the purpose: you work in Claude, and what you build there is a Make automation or a Make AI Agent.